**I assumed I should gzip my exports and redirect Claude to the bucket, like I do for browsers. Is that fine for a Claude connector download?**

No, both habits need to change. Under the experimental MCP files extension (`io.modelcontextprotocol/files`), storage that serves a connector's download should send the file uncompressed. A redirect fails the download, and so does any status other than `200` or `206`, so the URL that your tool returns must be the address that responds with the file itself.

One more header matters for large files. Send the same strong `ETag` in each response if your storage can. Without it, Claude might not finish a large download.